`data-flow`, `tool-call` and `event` are three of the connection types styled by the code map template in the playground skill of Anthropic's Playground plugin, where connections are the lines between components on an SVG architecture diagram. `data-flow` covers request/response and data passing and is a solid blue (#3b82f6) line. `tool-call` covers function calls and API invocations and is green (#10b981), dashed (6,3). `event` covers async events and pub/sub and is red (#ef4444) with a short dash (4,4).